After answering a round of setup questions, a contracts manager wants to know where her answers went and whether they will affect later reviews.

The cold-start-interview skill of the commercial-legal plugin, in Anthropic's anthropics/claude-for-legal repository, tells Claude to write what it learned into a team practice profile at this path:

```
~/.claude/plugins/config/claude-for-legal/commercial-legal/CLAUDE.md
```

Claude is told to create parent directories as needed and to use the lawyer's own words where possible, so she may recognize her phrasing in the file. The skill calls this document a living practice profile and treats it as the plugin config. Her answers matter for later work because every other skill in the commercial-legal plugin reads the profile before it does anything. The plugin's workflows include vendor agreement review, NDA triage and renewal tracking.